A knitting-pattern assistant built on Claude already has a bucket in its own cloud account, and the founder asks whether the conversation records and the review case files can land there as well. Enterprise Frontier Safeguards (EFS, in beta) handles this through customer-owned storage, which can deliver a workspace's Transcripts and Safety Cases to that kind of bucket.

The work has two parts, in order. First, check that the bucket is able to receive Transcripts and Safety Cases. Second, select that bucket for the workspace.

If the founder hoped to take only the case files, or to split the two kinds across separate buckets, the plan needs to change. Transcripts and Safety Cases go to the same bucket, and choosing one means choosing the other.